`/security-review`, an example Claude Code slash command in the plugin-dev plugin's command-development skill, sets `allowed-tools: Read, Grep` and `model: sonnet`. It directs Claude to look for SQL injection risks, cross-site scripting (XSS), authentication/authorization issues, insecure data handling, and hardcoded secrets or credentials. It also has Claude check practices: input validation, output encoding, secure defaults, safe error messages and logging with no sensitive data. Each issue is reported with file and line number, severity (Critical/High/Medium/Low), a description and a recommended fix, and issues are prioritized by severity.